**What finance tasks can I learn to automate with Claude Skills?**

*Question:* Hi all! I'm an analyst who has just started with Python, and I keep hearing about Claude Skills. Before I spend a weekend on the Cookbook's finance notebook, what will it actually teach me to do?

*Answer:* The Claude Cookbook notebook "Claude Skills for financial applications" (October 15, 2025) applies Claude's Excel, PowerPoint and PDF Skills to four jobs:

- Creating Excel financial models with formulas and charts
- Generating executive presentations from financial data
- Building portfolio analysis tools with risk metrics
- Automating reporting pipelines that produce several file formats

After a part on setup and data loading, the work is organized into three use cases: financial dashboard creation, a portfolio analysis workflow and an automated reporting pipeline. It expects you to have completed Notebook 1, "Introduction to Skills", beforehand.